**The Found part of the single-agent-loop-kit audit check-in**

Step 0 (Audit) of Anthropic's single-agent-loop-kit skill ends with a check-in that follows the layout in the skill's `SKILL.md`. Under Found, Claude presents the verdict table, which has one line per subagent carrying the single strongest piece of evidence for its verdict (a decision such as `fold`, `as-tool` or `keep`). Claude also names the verdicts it is least sure of. Found further states how many questions only an owner can answer are open, and that those questions are in `PLAN.md`.